**Q: If someone belongs to three groups, which Claude Code configuration do they get? And what about people in no group?**

With group configurations, the Enterprise plan feature of server-managed settings (not yet available with HIPAA enabled), every member receives at most one configuration, and it is the same on all their devices.

A member of any group that has a configuration gets the highest-ranked configuration among their groups. Your three-group member therefore receives just one: whichever ranks highest.

Everyone else receives the catch-all configuration, the fallback for unmatched members, provided you set one. That includes a member whose only group with a configuration was deleted.